The `customize` skill of the Legal Builder Hub plugin, in Anthropic's claude-for-legal repository, includes three example explanations of downstream effects for Claude to give. A newly watched registry is searched by `/registry-browser` alongside the existing ones and checked by `/auto-updater` on its next run. Moving QA strictness from strict to middle means `/skills-qa` reports the same findings but does not block install on the medium band unless the user confirms. Turning auto-update off makes the hub prompt before applying updates.